# Code Review: OpenTelemetry Options in an Anthropic TypeScript SDK Client

A pull request adds console tracing to a script that calls the Claude API. The author wants spans (OpenTelemetry's timed operation records) printed locally, the content mode set to `"content"`, and one call tagged with a conversation ID.

**Comment 1: conversation ID placement.** The draft put `conversationId` in the request body next to `model` and `messages`. It belongs in the request options, the second argument of `client.messages.create`, nested under `openTelemetry`. There it applies to that one call.

**Comment 2: content mode placement.** The draft set `contentMode` directly on the `openTelemetry` client option. It goes one level deeper, inside `traces`. The `tracerProvider` field stays directly under `openTelemetry`.

**Comment 3: console output.** For printing every span, build a `TracerProvider` whose `spanProcessors` array holds a `SimpleSpanProcessor`. The processor takes an object with an `exporter` key, set to a `ConsoleSpanExporter`. All three classes are exported by `@opentelemetry/sdk-trace`.

The revised version:

```typescript
import Anthropic from "@anthropic-ai/sdk";
import {
  ConsoleSpanExporter,
  SimpleSpanProcessor,
  TracerProvider,
} from "@opentelemetry/sdk-trace";

const provider = new TracerProvider({
  spanProcessors: [new SimpleSpanProcessor({ exporter: new ConsoleSpanExporter() })],
});

const client = new Anthropic({
  openTelemetry: { tracerProvider: provider, traces: { contentMode: "content" } },
});

const message = await client.messages.create(
  { model: "claude-opus-5-6", max_tokens: 1024, messages: [{ role: "user", content: "Hello, Claude" }] },
  { openTelemetry: { conversationId: "conv_42" } },
);
```

This version passes the provider to the client explicitly through `openTelemetry.tracerProvider`, and the call to `claude-opus-5-6` carries the conversation ID `conv_42`.